**Accept terms** is the button that accepts the terms for Enterprise Frontier Safeguards (EFS), a beta feature on Claude Models on Google Cloud (Anthropic managed). It appears on the **Enterprise Frontier Safeguards** card of the Programs page in the Claude Console (platform.claude.com/settings/programs). If the button isn't there, click **Open Verification Portal** on the same page and then click **Accept terms** in the portal. The Verification Portal can first ask you to confirm the program requirements.